Gabriel consults for several companies that build Zoom Apps. One runs many servers, one runs a single small server, one is serverless, and one has full user accounts. Each asks where to keep users' access tokens.

The Zoom Apps security guide in the partner-built Zoom plugin (anthropics/knowledge-work-plugins) keeps tokens server-side in every case and matches the storage to the setup. Redis suits multi-instance servers in production because it is fast, scalable and supports TTL (automatic expiry after a set time). An encrypted session suits simple apps on a single server, though it is tied to the server process. Firestore or DynamoDB suits serverless apps on Firebase or Lambda, as persistent, managed storage. An encrypted database suits complex apps with user accounts, giving full control and encryption at rest. Gabriel can give each client the option that fits its setup.